The BlackRock Advisor Center connector for Claude has tools beyond those named for analysis, portfolios, and models. Its marketplace listing on claude.com names two search tools, `search_products` and `search_securities`, and two tools with link in the name, `build_comparison_link` and `get_advisor_center_link`. The listing also includes `get_analysis_date` and `acknowledge_terms` among the tools of this connector for financial advisors.